Look at your IAM role names before running anything in an existing Terraform folder for Enterprise Frontier Safeguards (beta) customer-owned storage on Amazon S3. Newer names follow the pattern `anthropic-efs-<RoleDigest>-<ending>`, where `RoleDigest` is a 20-character value specific to the setup. A fixed name like `anthropic-efs-ingest` marks a setup from an earlier file. When that setup has already passed the Claude Console's **Test setup**, neither it nor its storage destination should be changed. In particular, keep the seven-role setup file out of its folder, since that apply deletes the fixed-name roles and Anthropic loses access.